Marketing staff at a travel company need Claude through Amazon Bedrock, but the onboarding guide makes them install AWS command-line tools first. Their administrator wants them to sign in from the app.

Claude Desktop on 3P supports that through `inferenceBedrockSsoStartUrl` (**AWS SSO start URL**, a string, since version 1.6259.0), which enables in-app AWS sign-in with no AWS CLI needed. It is set together with three other keys:

- `inferenceBedrockSsoRegion`: the IAM Identity Center home region.
- `inferenceBedrockSsoAccountId`: the 12-digit AWS account ID assigned to users in IAM Identity Center.
- `inferenceBedrockSsoRoleName`: the permission set that lets users run Claude in that account; for Bedrock it needs `bedrock:InvokeModel*`.

By default, values from a bootstrap server need user approval unless machine-scoped device management set its address. Values in an MDM profile, the local configuration file or the Enterprise Admin Console need none.